**Lab exercise log: why the request stayed pending**

*Goal:* grant more usage to a Claude Enterprise member who filed a spend limit increase request, using the Spend Limits API from the Python SDK.

*Step 1, finding the request.* I called `GET /v1/organizations/spend_limit_increase_requests`. Results arrive newest first, and the endpoint filters on `actor_ids[]` and on `status[]`, whose values are `pending`, `approved` and `denied`. Requests from people who have left the organization are excluded. The member's request was `slir_01AbCdEfGhIjKlMnOpQrSt`.

*Step 2, the wrong call.* I raised the member's cap with `POST /v1/organizations/spend_limits`. The limit changed, yet the request still read `pending`. Setting a limit directly does not transition a pending request. The approve endpoint, `POST /v1/organizations/spend_limit_increase_requests/{id}/approve`, writes the same per-user row and also moves the request to `approved`.

*Step 3, choosing the amount.* I looked for the figure the member wanted and found none, because increase requests carry no requested amount. The approving admin supplies the new per-user limit as a string in minor currency units. I settled on $750.00 USD, written `"75000"`.

*Step 4, the right call.*

```python
import anthropic

client = anthropic.Anthropic()
requests = client.beta.organization.spend_limits.increase_requests

result = requests.approve("slir_01AbCdEfGhIjKlMnOpQrSt", amount="75000")
print(result.id, result.status)
```

The status printed as `approved`.

*Note on identifiers.* My step 2 response contained an ID like `spl_01RsTuVwXyZaBcDeFgHiJk`, which is a spend limit ID and belongs with `spend_limits.retrieve` and `spend_limits.delete`. The methods `increase_requests.retrieve`, `.approve` and `.deny` each take an increase request ID, like the `slir_` value above.